**Q: I published a chat artifact that has features powered by Claude. When signed-in people use those features, whose usage limits take the hit? Can they keep a copy too?**

The usage is theirs. When someone signed in on a Free, Pro, Max, or Ultra plan opens your published Claude chat artifact (a legacy artifact shared with the "Publish" button), the features that use Claude count toward that person's own usage limits.

Those signed-in users can also copy and save the artifact, in addition to viewing and using it. Visitors without a Claude account can view and use it through the link, and they're asked to sign up only for the features that use Claude.